**Three timelines of agent work that comes back later**

On the Ramp episode of Office Hours, Claude Code creator Boris Cherny of Anthropic gave three examples that rely on a routine, which lets work run or check in at a later time.

**Cutting CI time with Fable.** This ran as a dynamic workflow: Claude directs many subagents, in parallel or in series, sometimes with extra rounds of adversarial verification. Telling Claude to "use a workflow" starts one, and Cherny regards it as a new form of test time compute.
- Fable profiled the CI and made one optimization after another.
- Once code landed, it used a routine to schedule itself for a day later, so it could get real production data.
- It repeated this for days on end.
- At the finish it showed him a chart. He put the change at, "I think," an 18-minute P50 (median) down to a 6-minute P50.

**Shipping an experiment with Claude Tag.** Cherny calls this a vertical slice of engineering work.
- At the start, he makes the request. Tag builds the experiment and lands the PR, which he stamps.
- The next day, prompted by a routine it set for itself, Tag checks that exposures are balanced. It also raises exposure and confirms the experiment is running.
- Maybe a couple of weeks later, it puts up another PR to ship a variant.

The request and the stamp were his only involvement.

**Deleting dead code.** This routine of his runs every day. It belongs to what he calls the horizontal slice: a task every engineer does daily, such as code review, babysitting a PR or addressing feedback, moved into a loop or routine. His team has dozens of them, he said.